An auction-catalog agent writes a separate note for each lot it describes. One morning it can't save notes for new lots, although it still reads and corrects older ones. The developer's backfill script, which adds notes directly, fails as well.

That pattern points to a full memory store. In Claude Managed Agents, each memory store (beta) holds at most 10,000 memories. At the limit, writes of new memories fail by both routes: direct `POST /v1/memory_stores/{memory_store_id}/memories` calls, such as Python's `client.beta.memory_stores.memories.create()`, and the agent's file writes to unmapped paths. Memories that already exist stay readable and editable, which explains why corrections kept working.

The developer can delete stale or redundant memories, or attach a fresh store for new lots and attach the full one with `read_only` access. The limit is per store, so the fresh store has its own 10,000.